**Following the agent's progress from the terminal**

A developer who wants to see what happens between submitting a prompt and receiving a question can look at the terminal rather than the browser. Lines like the following are printed there, one for every event streamed by the Claude Agent SDK:

```
block: tool_use (AskUserQuestion)
[stream] system/init
```

They make the server-to-browser round trip visible as it unfolds, including the use of the `AskUserQuestion` tool. The logging comes from the Node.js server in Anthropic's TypeScript branding-assistant sample, the AskUserQuestion HTML previews demo.